**A vault is attached, yet the mount still carries a token**

Java code that mounts a GitHub repository on a Claude Managed Agents session (beta) may already pass a vault ID, and a `ghp_` token still shows up in the request. The two serve separate roles. What the vault holds is the GitHub MCP credential. The token for the mounted repository travels with the repository resource itself, beside its URL and mount path, and every mounted repository states its own. The builder method for that value is `.authorizationToken(...)`.

```java
BetaManagedAgentsGitHubRepositoryResourceParams.builder()
    .url("https://github.com/org/frontend")
    .mountPath("/workspace/frontend")
    .authorizationToken("ghp_your_github_token")
    .build()
```